Claude Cowork sessions live with the user's account rather than on a single device. Since Anthropic's August 12, 2026 announcement, the side panel of the Claude in Chrome browser extension runs such a session, so a user can start work in the browser and pick it up later somewhere else.